A bookkeeping automation had been clicking through desktop ledgers without trouble. Then its developer changed the model to Claude Opus 5.5 on the Claude API, and every request started failing with a 400 error.

The cause is the version of the computer use tool in the request, which still declares `computer_20251124`. Some models, Claude Opus 5.5 on the Claude API among them, accept only the `computer_toolset_20260801` toolset and return a 400 error for earlier versions such as `computer_20251124` or `computer_20250124`. The fix is to migrate to the toolset, which needs no beta header. In Python, the request arguments become:

```python
model="claude-opus-5-5",
tools=[{"type": "computer_toolset_20260801"}],
```

The handler must also match the toolset's format: each `tool_use` block names a member tool such as `left_click` and carries `"toolset_name": "computer"`.